**Reading a workflow script before letting it start**

To inspect what a Claude Code dynamic workflow (a script that coordinates many subagents) will do before it starts, use the CLI's approval prompt. Planned phases are shown there, and the code itself is reachable two ways: choose **View raw script**, or press `Ctrl+G` to open it in your editor. If you want to attach a remark to your decision, select **Yes, run it** or **No** and press `Tab`. Cancelling is done with **No**. The remaining option, **Yes, and don't ask again for `<name>` in `<path>`**, shows up only for bundled, saved, or plugin workflows invoked by name.